The level of your Compliance Access Key decides whether you must say which Access Transparency transparency log (beta) you want. With an organization-level key the answer is implied: it reads its own organization's log and cannot name any other. With a parent-organization key you point at a single enrolled child on each request, and skipping that step produces `400`. The pointer is the `organization_id` query parameter, written as an organization UUID or an `org_...` tagged ID. A malformed one is also answered with `400`.

```bash
curl --fail-with-body -sS \
  "https://api.anthropic.com/v1/compliance/transparency_log/keys?organization_id=$CHILD_ORG_ID" \
  -H "x-api-key: $ANTHROPIC_COMPLIANCE_ACCESS_KEY" \
  -H "anthropic-version: 2026-10-21"
```